**Why do I get thinking token estimates on Claude Sonnet 5.6 but not on Claude Opus 4.8?**

*Same code, same `thinking-token-count-2026-05-13` beta header, `display: "summarized"` on both.*

The combination of model and `display` value explains it. `display` is the Claude API setting that picks what thinking text is returned, and the beta `estimated_tokens` field on streamed `thinking_delta` events depends on it:

| Model | `display` values that give estimates |
| --- | --- |
| Claude Opus 5.6, Claude Sonnet 5.6 | Any value |
| Other models | Any value except `"summarized"` |

Claude Opus 4.8 falls in the second row, so a `"summarized"` request produces no estimates there. Claude Sonnet 5.6 is in the first row, which is why it sends them even with summaries turned on.